Priya leads a mobile team whose Claude Code cloud sessions run on the company's own hosts. Twice this week, developers messaged her that their work was stuck in line with nothing picking it up, and she wants to hear about it before they do.

Her team uses a Claude Code self-hosted environment, in public beta on Team and Enterprise plans, with on-demand runners. A runner executes sessions, and the autoscaling orchestrator starts runners as sessions queue. The Prometheus alert `ClaudeOrchestratorSessionsWaiting` matches her need. It has severity `warning` and fires once the count of sessions waiting for a runner has stayed above 0 for 10 minutes.

On a busy fleet some session may always be waiting. In that case Priya raises the `> 0` at the end of the alert's expression above the number she usually sees.